Tomás, a developer at a retail chain, zipped a slide-branding skill from his project directory, which left `SKILL.md` three folders deep. He listed the zip in the `skills` array of the bootstrap endpoint that feeds admin-provisioned skills to the Claude for Microsoft 365 add-in on Microsoft Foundry. The skill never loaded in PowerPoint.

The add-in looks for `SKILL.md` in two places only: at the top of the zip file, or in a single folder that holds everything in the zip file. Tomás should repack the archive in one of those layouts. His OpenTelemetry collector receives a `Bootstrap skill failed to load` warning whose `reason` confirms the cause. `no SKILL.md` means the file is empty, or is a zip whose `SKILL.md` is missing or empty. `invalid zip` means the file starts like a zip file but the add-in can't read it as one.